**`5.0` becomes `5` when toml moves to TypeScript**

JavaScript's number model loses the `.0` of an integral float, so both TypeScript ports of toml 0.10.2's encoder wrote `5` in place of Python's `5.0`. Behavior was identical, and just one port, the rulebook-guided Translation A, marked the divergence; the scratch Translation B left it unflagged. The proposed remedy, Amendment 4, was for the rulebook to state that the loss is accepted, which would let the parity harness normalize it. "Both defensible" was the verdict reached in the run1-toml difference report of Anthropic's `code-migration-kit-with-claude-code` repository.